**Four wrong assumptions about Anthropic's Rust SDK, corrected**

Experienced Rust programmers tend to bring habits to the beta `anthropic` crate for the Claude API that don't match its design.

**"I'll fill in the request with a struct literal."** The compiler rejects it. Optional fields are set by calling a method that carries the field's name, as in `params.system("Be brief.")`. A type that has several required fields is started with `builder()` and finished with `build()`.

**"`None` can only mean one thing."** For a nullable field it has two possible meanings, and the caller picks. Import `anthropic::OptionExt`, then call `.or_unset()` on the `Option` so that `None` drops the field, or `.or_null()` so that `None` is sent as `null`. The second form deserves care, because `null` often wipes a value already stored.

**"Images need base64 first."** The SDK encodes them. Raw bytes go straight into the block constructor, and the block shares a user turn with text:

```rust
MessageParam::user([
    ImageBlockParam::from_bytes(bytes, Base64ImageSourceMediaType::Png).into(),
    ContentBlockParam::text("Which part is labelled B?"),
])
```

PDFs get the same treatment through `DocumentBlockParam::from_pdf_bytes(bytes)`.

**"Awaiting `list()` gives me everything."** It gives a single page. Complete results come from calling `.auto_pager()` in place of `.await` and looping on `try_next().await?`, with the SDK requesting the further pages.